**Three of my sample requests make the Claude agent send real emails, and I have no sandbox for that tool. Skip the effort test entirely?**

You don't have to skip it, but those three can't be replayed as they are. A Claude API effort sweep re-sends sample requests at each `output_config.effort` level, and any tool the model calls during a replay really executes. Before replaying, either stub the tools that mutate real state or point the replay at a scratch environment.

Since you lack a sandbox, try stubbing the email tool. If that isn't possible either, sweep only the requests that are safe to replay and say in your results that the others were left out. A sweep is never worth a mutation in production.